**Getting a 1 million token context window in Claude Code**

Whether you need a special alias for a 1 million token context window in Claude Code depends on the model version behind `sonnet` or `opus`. Sonnet 5 and later, along with Opus 4.7 and later, already include a 1M window natively, so adding a suffix has no effect there. If `sonnet` resolves to Sonnet 4.6, the `sonnet[1m]` alias supplies the larger window. For long sessions on an Opus version without the native window, the matching alias is `opus[1m]`.

```text
/model opus[1m]
```